File extension decides which chemistry viewer a result opens in when Claude Science is added to Claude and the chat is on a computer. A `.mol` or `.sdf` file lets a user set drawings, formulas and weights of compounds against each other in the small-molecule viewer. Rotating a model, restyling it or locating residues in its sequence calls for a `.pdb`, `.cif`, `.mol2` or `.xyz` file, which opens in the viewer for proteins and other 3D structures.